**Two Google data settings to disable for EFS: two calls, or one?**

*Preparing an existing Google Cloud project to serve Claude models under Enterprise Frontier Safeguards.*

A single `setPublisherModelConfig` request turns off both Google's data retention and its data sharing for one Claude model. Do this before enrolling the project in Enterprise Frontier Safeguards (EFS, in beta, or Preview on Google Cloud), authenticating with a gcloud access token:

```bash
curl "https://HOST/v1beta1/projects/PROJECT_ID/locations/LOCATION/publishers/anthropic/models/MODEL:setPublisherModelConfig" \
  -H "Authorization: Bearer $(gcloud auth print-access-token)" \
  -H "content-type: application/json" \
  -d '{
    "publisherModelConfig": {
      "claudeFeatureConfig": {"advancedAiEnabled": false},
      "dataSharingEnabledProvider": "MODEL_PROVIDER_UNSPECIFIED"
    },
    "updateMask": "claudeFeatureConfig.advancedAiEnabled,dataSharingEnabledProvider"
  }'
```

`HOST` and `LOCATION` belong to the endpoint you're changing. Repeat the request for each project, model and endpoint where either setting is on; new projects start with both off. Organizations in the Cyber Verification Program should ask their Anthropic account team before running it.